An engineer who inherited a farm-equipment maintenance bot finds an ID starting with `env_` in a config file and no notes. She wants to see that setup, and to learn what other setups exist.

That ID names a Claude Managed Agents environment, the configuration (cloud networking settings, for example) that a session, one run of an agent, references through `EnvironmentID`. The Anthropic Go SDK offers two read calls in its `Beta` namespace. `client.Beta.Environments.List` returns environments, and `client.Beta.Environments.Get` retrieves a single one by ID:

```go
environments, err := client.Beta.Environments.List(ctx, anthropic.BetaEnvironmentListParams{})
if err != nil {
    panic(err)
}
fmt.Printf("%+v\n", environments)

// envID holds the env_... value from the config file
env, err := client.Beta.Environments.Get(ctx, envID, anthropic.BetaEnvironmentGetParams{})
if err != nil {
    panic(err)
}
fmt.Printf("%+v\n", env)
```

Each method takes its own params struct, `BetaEnvironmentListParams` or `BetaEnvironmentGetParams`, and both can be passed empty.